The Operations Command Center, built by the morning-plant-pulse skill in Anthropic's Claude for Manufacturing plugin, is a static page. Each number on it is computed in code while the skill runs and is then written into the HTML. Opening the page triggers no read of the database. Two things follow from this design: the page works for anyone it is shared with, and the figures block covers every number that appears on it.